**Did `sandbox.enabled: true` always mean Claude Code was sandboxed?**

*I set `sandbox.enabled: true` ages ago and assumed Claude Code would complain if the sandbox couldn't run. No message means I'm protected, correct?*

Not on older versions. Before the fix, if `sandbox.enabled: true` was set but dependencies were missing, the sandbox was disabled silently. Claude Code 2.1.78 (March 17, 2026) fixed this as a security issue and made Claude Code show a visible startup warning in that situation. Check your version with `claude --version`, and watch for that warning at launch.

If a warning isn't strict enough, version 2.1.83 (March 25, 2026) added the `sandbox.failIfUnavailable` setting, which exits with an error when the sandbox is enabled but cannot start, instead of running unsandboxed.